# Tools as Python functions: the MCP Python SDK

An MCP (Model Context Protocol) server offers tools that Claude can call. Claude needs a schema for each tool, which is structured metadata that tells it when the tool applies and how to use it. These schemas can be written by hand as complex JSON. The official MCP Python SDK removes that step: the developer writes an ordinary Python function, adds a decorator, and the SDK generates the complete schema.

The code on this page is for version 1 of the SDK. In that version, a server starts from the `FastMCP` class:

```python
from mcp.server.fastmcp import FastMCP

mcp = FastMCP("DocumentMCP", log_level="ERROR")
```

The single line after the import yields a fully functional MCP server. It can handle tool definitions, client connections and message routing.

Tools are attached to that `mcp` object with a decorator that carries a name and a description:

```python
@mcp.tool(name="...", description="...")
```

Placing this line directly above a function is enough to make the function a tool. Registration happens automatically through the decorator, so there is no separate step that adds the tool to the server.

The approach pays off beyond the initial typing. A tool that is a plain Python function is more maintainable and easier to test than one described by a hand-written JSON schema, and Claude still receives all the metadata it needs to use the tool effectively.